To refer to an owner's tool without ranking vendors, a skill in Anthropic's small-business plugin can say "whichever is connected" or "the connected ledger." It can also name the category with its members: "a ledger (MYOB, NetSuite, QuickBooks, Xero, or Zoho Books)." A fourth phrase, "the one the owner named as source of record," points to the connector the owner chose for figures that need a single origin. These wordings replace terms like "default" and "primary" under the plugin's connector neutrality rule, `shared/connector-neutrality.md`.